A developer adds a check that stops a doomed configuration before anything is sent. A colleague asks whether it would also stop someone who is only tearing the resource down or importing one.

The Anthropic Terraform provider's REVIEW.md requires that an error moved from apply to plan be raised only on a plan that would send the failing request. Terraform also validates the configuration of an imported resource whose block leaves the argument or nested block out. It validates under `plan -generate-config-out` and `plan -destroy` too, and a value can be unknown at plan time. All of those must go on working as they do on the base branch, which review treats as released.

Meeting this condition can mean raising the error from `ModifyPlan`, where the planned action is known, rather than from a validator.